**Q: Generic drug, clinical-trial-protocol skill: what data does it pull?**

For a generic, the skill in Anthropic's anthropics/healthcare repository runs its ANDA (Abbreviated New Drug Application) research track. Claude is told to query the Orange Book for the Reference Listed Drug (RLD), the drug whose data the generic relies on, and to extract these items:

- the NDA (New Drug Application) number and drug name
- the active ingredient or ingredients, with name and strength
- the dosage form and route, such as an oral tablet
- patent numbers and their expiration dates
- the exclusivity expiration, which is the date when a generic can be approved
- the TE code, a therapeutic equivalence rating